On her home Linux box, a hobbyist passed every version check, but the agent's sandbox will not start for the first session. She considers switching a strict setting to a lenient one.

The OpenShell quickstart for Claude Managed Agents needs the Landlock kernel feature on Linux, and nothing in the walkthrough tests for it up front. Because `policy.yaml` sets `compatibility: hard_requirement`, NVIDIA OpenShell refuses to start the sandbox on a kernel that cannot enforce Landlock, and this shows up in step 6, when the first session runs.

The fix is a kernel with Landlock on. Switching to `best_effort` is the wrong move: it starts the sandbox with no filesystem rules at all. The error would disappear, and the agent's tools would then run without the file restrictions the policy defines.